The builder of a chess-coaching site wants a dial for how much reasoning goes into each move explanation. He searches the request options for Claude Sonnet 5.6 on the Messages API, expecting a token allowance or an on/off switch.

The dial is effort. It is the only request parameter that controls how much Claude Sonnet 5.6 thinks; this model doesn't accept a thinking budget or a setting that turns thinking off. Effort goes inside `output_config`, as in this Python SDK call:

```python
client = anthropic.Anthropic()

response = client.messages.create(
    model="claude-sonnet-5-6",
    max_tokens=4096,
    messages=[{"role": "user", "content": "Explain why controlling the center matters."}],
    output_config={"effort": "medium"},
)
```

To minimize thinking, he changes `"medium"` to `"low"`. His site's dial therefore maps to one value, the `effort` key.